Results from the ZAP and Nuclei engines, delivered as SARIF or CSV files, need to be interpreted and tied back to the code that is vulnerable. Code Traceback annotations are what locate that code in this workflow. The NightVision plugin, listed in the Claude plugin marketplace, handles both the interpretation and the pinpointing through its Scan Triage skill.